Someone with a Claude account outside a company's enterprise might try to connect Gmail, Google Drive, Slack, or Microsoft 365 with a company email address. A parent organization enrolled in centralized management, an Enterprise plan beta, can block that for these and other supported connectors. A parent owner or admin opens the Domains page at admin.claude.com and turns on the setting named "Restrict verified-domain connectors to your enterprise".